A consultant writing his first plugin agent for Claude Code is unsure what belongs at the top of the file and what belongs underneath. The example deployment-orchestrator agent in the sample `enterprise-devops` plugin, part of the plugin-structure skill in Anthropic's plugin-dev plugin, shows one layout. The file opens with YAML frontmatter, the block of metadata between two `---` lines, and that block holds two fields: `description` and `capabilities`.

```markdown
---
description: Orchestrates complex multi-environment deployments with rollback capabilities and health monitoring
capabilities:
  - Plan and execute multi-stage deployments
  - Coordinate service dependencies
  - Monitor deployment health
  - Execute automated rollbacks
  - Manage deployment approvals
---
```

Below the closing `---`, a Markdown body follows. It covers the agent's expertise, its orchestration process and its integrations, so the short summary sits on top and the detail comes after.